**Does an organization-scoped Claude key unlock every workspace we have? And is there a catch versus pinning it to one?**

It reaches only the workspaces where the role of its owner (you or a service account) allows API use. The catch is that each Claude API request must then name a workspace, using this header:

```http
anthropic-workspace-id: YOUR_WORKSPACE_ID
```

Admin API requests refuse that header, so leave it out of them.

A personal or service account key scoped to one workspace works only there, and its requests can omit the header. It also has two extra ways to stop working: its owner loses access to that workspace, or the workspace is archived. Choose organization scope when one Developer API key has to serve several workspaces.